A connector app pinned in Claude on the web won't show up in Claude Desktop, because each browser stores its own pins. Other limits apply too: health and banking apps aren't pinnable yet, the "+" control is missing on some Free accounts, and Claude Mobile doesn't support pinning yet. The rollout covers web and Claude Desktop accounts that have the new Claude experience. Where it is available, a user keeps an interactive connector (one that shows a live app) in the sidebar by hovering over the library there, clicking "+" and choosing "Pin to sidebar."